Close to a deadline, Nadia takes two shortcuts in her patch to the Anthropic SDK for Java. She adds her brand-new code to the project's baseline file, and she pulls a value out of raw JSON by typing the field's name, although the generated model class already has a method that returns it.

The repository-specific rules in REVIEW.md of anthropics/anthropic-sdk-java make each shortcut an Important finding. One rule flags a new entry in `config/detekt/baseline-*.xml` for code the diff adds. The other flags a field read by name out of a `JsonValue`, whether through `_json()`, `asObject()` or `JsonValue.from(model)`, when a generated accessor returns it. That condition holds in Nadia's case, so she removes the baseline entry and reads the field through the generated accessor.